Document editing, linting, and bulk review are the three areas of Legora's legal-AI agent that the company rebuilt around coding-agent principles, according to the description of a Code with Claude session. A live demonstration of the agent was part of the same talk. The speaker was Legora Staff Software Engineer Jakob Emmerling, and the title was "What legal agents inherit from coding agents: lessons from Legora."